Rung 1 and rung 2 of the hours ladder in Claude for Manufacturing's quote-build skill each build their range differently. Rung 1 is a routing for the part and revision being quoted: its standard is the expected value, and recorded actuals for the same operation supply low and high where they exist. Without such actuals the range is one point, printed as "no spread available". Rung 2 is actual hours from closed production work orders: the median of the recorded work orders is expected, with the lowest and highest serving as low and high.